**The compaction event in the Cookbook research run**

Compaction, the Claude API's `compact_20260112` context edit (beta `compact-2026-01-12`), fired once in the Claude Cookbook demo of March 20, 2026, at turn 4. By then the research agent had read eight files of about 27,000 tokens each, four in a first batch and four in a second. The second batch pushed context past the 180,000-token trigger. All prior turns were replaced by a summary of about 2,783 tokens, and on turn 5 the context measured 5,635 tokens.